**Once a document is out with RIA Sign, what can I still do from Claude? I tend to lose track of who has signed, and sometimes I send things I need to pull back.**

Quite a lot stays in your hands. The RIA Sign plugin tracks sent signature requests as envelopes, and from Claude you can check an envelope's status, send reminders to signers, and cancel an envelope you need to pull back. When signing is finished, you can download the signed PDF. On the account side, the plugin also lists your contacts, your templates, and your usage. All of this runs through the RIA Sign account you connected with OAuth.